**Q: The thinking blocks in our stored chats came from Claude Haiku 5.5. Surely Claude Sonnet 5.6 only validates blocks it produced itself?**

That assumption is wrong. The prefix check, which confirms that the system prompt, tools and earlier messages before a returned thinking block are unchanged, also covers blocks from Claude Haiku 5.5 and Claude Sonnet 5.5. By default, failing it on Claude Sonnet 5.6 returns a 400 error. So make any migration changes to the system prompt or tools in new conversations.

A running conversation that needs an edit, or already has one, has two options. You can finish it on your current model, or drop the failing blocks. Dropping requires the `thinking-binding-controls-2026-08-01` beta header and `prefix_mismatch_behavior` set to `"drop_block"` until the conversation ends. It can raise output tokens, so treat it as a stopgap.